**Q: Before I install Task Manager for GoHighLevel, I'd like to know what's in the box. How many skills does it come with, and what are they called?**

The Task Manager for GoHighLevel plugin in the Claude marketplace includes seven skills: `add-tasks`, `complete-tasks`, `find-tasks`, `more-gohighlevel-tools`, `move-tasks`, `plan-my-day` and `project-boards`. Five of them work with ordinary GoHighLevel tasks by adding, completing, finding or moving them, or by planning a day or week around them. `project-boards` works with GoHighLevel Project Management, while `more-gohighlevel-tools` handles the parts of GoHighLevel other than tasks.